Every week, a veterinary clinic network's IT lead asks which outside websites were newly allowed or blocked for Claude in the clinics' Slack channels. The developer answers by comparing screenshots.

Those settings are domain entries in a Claude Tag Bundle, and the Activity Feed records their changes while the Compliance API is on for the organization. Event names call a domain entry a proxy rule. Adding an entry records `ccr_agent_proxy_rule_created`, and changing one records `ccr_agent_proxy_rule_updated`. Both events describe the entry as it is after the change.

One query covers edits made in claude.ai and edits made with the Claude Tag API, which is in beta for Claude Enterprise organizations only. Bundle credentials record the same two events, so not every result is a domain entry. A request that returns `503` can record events even if nothing was stored, so the developer should read the Bundle's domain entries to check.